The finance lead at a crossword publisher agrees to spend up to twenty-five dollars each time an agent reworks the grid-checking scripts. Her developer opens the Rust code and types `.amount("25")`.

That value asks for 25 cents. A session in Claude Managed Agents (beta) accepts a budget, which is a spending cap, and the amount is a string counted in cents. In the Anthropic Rust SDK, twenty-five dollars is written as `"2500"`:

```rust
use anthropic::types::beta::{BetaCurrency, BetaMonetaryAmount};

// 2500 cents = $25.00
let cap = BetaMonetaryAmount::builder()
    .amount("2500")
    .currency(BetaCurrency::Usd)
    .build();
```

On the same scale, `"500"` means $5. The developer passes `cap` to `BetaManagedAgentsBudget::limit(cap)` and hands the result to `.budget(...)` on `SessionCreateParams`. This has to happen in the call that creates the session, because a budget can't be added to a session afterwards.